Priya runs a small bookkeeping practice, and a contractor set up an automated agent that works on a spreadsheet she uploaded. She wants to tell the agent where to find that spreadsheet, but nobody recorded the location.

The Anthropic Terraform provider, which is in public beta, can look it up. Its `anthropic_beta_deployment` data source reads a deployment, meaning a configured instance of an agent. Each `resources.file` entry has two read-only attributes: `file_id`, the ID of a previously uploaded file, and `mount_path`, where the file is mounted in the container. The mount path defaults to `/mnt/session/uploads/<file_id>`, so if no path was set, her spreadsheet sits in that folder under its file ID. Here the file is the first attached resource:

```terraform
data "anthropic_beta_deployment" "books" {
  deployment_id = var.deployment_id
}

output "file_path" {
  value = data.anthropic_beta_deployment.books.resources[0].file.mount_path
}
```